**Q: When a user flips our app into a "short answers" mode halfway through a chat, I rewrite the `system` string and resend. That seems to wreck prompt caching. Is there a better way with the Claude API in TypeScript?**

There is, on models that support mid-conversation system messages. Prompt caching is a prefix match, so changing any byte of the top-level `system` invalidates everything after it. Leave `system` untouched and append the new instruction to `messages`, after the user's turn:

```typescript
messages: [
  ...history,
  { role: "user", content: userMessage },
  { role: "system", content: "Terse mode enabled - keep responses under 40 words." },
],
```

The cached prefix is preserved, and the message carries operator authority, meaning it counts as an instruction from you, the application's operator. The pattern suits instructions that arrive mid-conversation, such as mode switches or injected state. Unsupported models return a 400.